Deploying another Claude Enterprise MCP tunnel stack through Argo CD, without losing one that is already running, calls for a separate Application. Reuse of the existing one would swap out the live stack. What do you call the new Application, and where does it deploy? Both answers are the install's name: the Application carries that name, and its destination is the Kubernetes namespace named the same way.